# How to write and run `simulate.py` for Clinical Trial Forecast

These steps follow the simulation brief (`prompts/sim_brief.md`) of the Clinical Trial Forecast skill in the anthropics/life-sciences repository. The skill estimates a registered trial's probability of success, and `simulate.py` is the simulation script that an agent writes under the brief.

1. **Limit the imports.** The script may use numpy, scipy and the Python standard library, and nothing else.

2. **Name functions after trial events.** Every function should be short, and its name should say what it does in the trial. The brief offers `sample_epistemic`, `simulate_trial`, `analyze_trial` and `program_success` as examples.

3. **Add two overrides.** The script must accept both of these options:

   ```
   --scenario <id>
   --set <param_id>=<value>
   ```

4. **Make the standard command work.** This command, where `{{n_sims}}` stands for the number of simulations, must run end to end in under 60 minutes:

   ```
   python3 simulate.py --n-sims {{n_sims}} --seed 1 --out results.json
   ```

5. **Start it in the background.** The agent's bash tool stops any single command after about 5 minutes, so the run is launched with bg.py. The rules for the agent's step explain how to do that.

6. **Split a run that is too long.** A run that would go past the 60-minute limit is broken into pieces, and each piece writes its own file.

7. **Keep the log.** `run_log.txt` records what was run, in the order it was run, together with the outputs. The same file holds the implementation choices, meaning the interpretations adopted where the parameter sheet `params.json` was ambiguous, and the two-seed reproducibility check.